Moving a packaged workflow from direct Claude requests to a Claude agent changes how it is wired in. On the request side, which is the Messages API, the developer supplies the code execution tool and gives a `type` and a `skill_id` for every entry under `container.skills`. On the agent side, which is Managed Agents, the workflow comes from a GitHub repository mounted on the session or from the `skills` array on the agent. The feature behind both setups is Agent Skills, Claude's modular packages of instructions and resources.